The task-time equation for Claude API latency (task time = calls × time to first token + output tokens ÷ output speed + everything else) is first-order. It is useful for deciding the order in which to try changes, but it does not decide whether a change worked. A prefetch that delays the first token, or a smaller model that finishes later, becomes apparent only when the change is measured.